Nadia's plugin for a data team holds only skills and commands written in Markdown, with no hooks and no tool pre-approvals. Still, it came back rated `privileged`, and she can't see why text would earn that.

In the Plugins API (Claude Enterprise organizations only), the `reach` field also considers body text. A version that is not `remote` is `privileged` if any skill or command contains a shell command marked with `!`, because Claude Code can run such a command when it loads that text. The same holds for text that could become such a command once an argument or a plugin option is filled in.

Her search shouldn't stop at declared skills and commands. Text in other Markdown files can count too, for example any file named `SKILL.md`, or every Markdown file if the server cannot tell which ones Claude Code would load.